**Test plan: preflight checks for a Claude Sonnet 5.5 gateway**

An internal gateway validates requests before forwarding them to Claude Sonnet 5.5. These cases define its expected behavior.

**T1. Bedrock IDs.** Given the target Amazon Bedrock, the gateway resolves `anthropic.claude-sonnet-5-5`. Given Amazon Bedrock (bedrock-runtime), it resolves `global.anthropic.claude-sonnet-5-5`.

**T2. Unprefixed IDs.** For the Claude API, Claude Platform on AWS, Microsoft Foundry, and Claude Models on Google Cloud in either its Google managed or Anthropic managed form, the result is `claude-sonnet-5-5`.

**T3. Synchronous output cap.** A Messages API call asking for 150K output tokens is refused locally, because Claude Sonnet 5.5 produces at most 128K tokens synchronously.

**T4. Batch output cap.** The same 150K request passes when it goes through the Message Batches API with the `output-300k-2026-03-24` beta header, which permits up to 300K output tokens in beta. Without the header, the gateway refuses it.

**T5. Cache threshold.** A 500-token prompt marked for prompt caching triggers a warning, since Claude Sonnet 5.5 needs at least 512 tokens to cache. A 512-token prompt passes.

**T6. Cost estimate.** One million tokens are priced at $2.00 as base input, $2.50 as a 5-minute cache write, $4.00 as a 1-hour cache write and $0.10 as a cache read.

**T7. Limit drift.** A scheduled job uses the Models API, which lets code query a model's limits and capabilities, and compares the answer for Claude Sonnet 5.5 with the gateway's stored values. A mismatch fails the job.